Ben, a data analyst, watched a coworker type `/voice` in Claude Code and wanted to try it. On his own machine, which is signed in a different way, the command isn't in the slash menu at all. He reinstalled Claude Code and still couldn't find it.

The likely cause is his authentication setup. Claude Code 2.1.84 (March 26, 2026) began hiding slash commands that are unavailable for the current auth setup instead of showing them. The commands named as examples were `/voice`, `/mobile`, `/chrome` and `/upgrade`, and that list was not exhaustive. Before this version such commands were shown even when they weren't available. On 2.1.84 or later, two people running the same version can therefore see different menus. Ben should compare how he and his coworker are authenticated, since that determines whether these commands appear.